The FHIR Developer agent skill is an agent skill for Claude Code aimed at healthcare integration work. It helps Claude Code connect healthcare systems faster and with fewer errors, which improves the interoperability of medical data. The skill does this by giving Claude Code specialized knowledge of HL7 FHIR R4, a standard for healthcare data exchange.